The tunnel token in MCP Tunnels, the private beta feature linking Claude to private MCP servers, carries a specific credential risk. An attacker who obtains the token together with either one of the customer's TLS private keys could impersonate the customer's MCP Gateway. That attacker could then read MCP request payloads, including OAuth tokens. The customer needs to protect these credentials according to its organization's security requirements, including file permissions, encryption at rest, and secrets management.